**I keep logging the error body from Anthropic's token endpoint hoping it explains why my Entra token was refused. Where's the real reason?**

It isn't in the body. A rejected Workload Identity Federation exchange returns an opaque `401` `authentication_error` whose message is `Authentication failed`. Open the authentication history page in the Claude Console, at `platform.claude.com/keys/workload-identity?tab=history`, to see the deny reason. After that, decode the token Microsoft Entra ID issued and compare its claims with your configuration: `iss` against the issuer's `issuer_url`, `aud` against the rule's `audience`, the lifetime against `max_jwt_lifetime_seconds`, and the claim names the rule matches against those the token really carries.